`Claude-Platform` is the user agent value on OpenTelemetry span deliveries from the Claude API. Each request that goes to a destination, meaning the OTLP endpoint that an organization added to receive spans, includes this header:

```
User-Agent: Claude-Platform
```

It is present on every such request that the API sends.